A managing director considering an AI course for executives wants to know whether its teachers have actually used the technology in their own jobs, or only read about it. At Quantium, the AI and data analytics company headquartered in Australia, some of the material comes from the top. Justin Spratt, Executive, AI Partnerships at Quantium, told Anthropic in a Q&A that the company's CEO, Adam Driussi, spent significant time building his own digital twin and a digital advisory board. That work forms some of the teaching material for AI Executive Edge, Quantium's peer-to-peer generative AI masterclass for the C-suite, in which Quantium's leadership team runs three hours of practical, in-person training for other CEOs and executives.